An insurance-quote chatbot reaches Claude through the Amazon Bedrock client of the Anthropic TypeScript SDK. Its developer assumes the API version change concerns only direct callers and treats the v1 upgrade as routine.

The upgrade changes the API version. Earlier SDK and CLI versions sent `anthropic-version: 2023-06-01` on every request. The new ones, such as `@anthropic-ai/sdk` 1.0.0, send `2026-10-21`, and so do their Amazon Bedrock and Google Cloud clients. Removed parameters such as `temperature`, and old field names, are gone from SDK types and from CLI flags and output.

On Bedrock, `2026-10-21` is available only for Claude 4.7 and later models. If the chatbot calls a model numbered 4.6 or lower, it should stay on its current SDK version until it switches models. Otherwise, `@anthropic-ai/bedrock-sdk` moves to v1 in the same upgrade.